Suppose the API stores a response at 14:00 and nothing further is sent. The application should plan as though the stored conversation expires at 14:05, which is 5 minutes after that last stored response. By 15:00 at the latest, 1 hour after the last use, the API has deleted it. These are the lifetime rules for message threads, a beta feature of the Claude Messages API that lets later requests send only new messages. The application's own copy of the conversation has to cover gaps like this.